**What should I watch to know the old certificate is no longer being served by my MCP tunnel?**

That depends on how the Claude Enterprise MCP tunnel is deployed. On Helm, wait for the rollout to end and for this command to list no old pod:

```bash
kubectl -n mcp-tunnel get pods -l app.kubernetes.io/component=gateway
```

On Docker Compose, rerun this from the deployment directory:

```bash
docker compose logs --since 1h mcp-proxy
```

Look for `TLS certificate reloaded` with a timestamp later than the setup run; an earlier one doesn't count. If 2 minutes pass without that line, create the proxy and tunnel client containers again. Any hosts you added also need the new certificate copied to them.